**Checking the S3 session adapter against real object storage**

To see the Claude Agent SDK for Python's example S3 transcript store (a reference `SessionStore` adapter) work against actual S3-compatible storage, start a local MinIO container and create a bucket once. Then supply an endpoint, bucket, access key and secret key through four `SESSION_STORE_S3_*` variables; without them the tests skip. Cleanup is automatic, since objects are written under a random prefix that teardown empties. The suite is `tests/test_example_s3_session_store_live.py`.

```bash
docker run -d -p 9000:9000 minio/minio server /data
# create the bucket once:
docker run --rm --network host minio/mc \
    sh -c 'mc alias set local http://localhost:9000 minioadmin minioadmin && mc mb local/test'

SESSION_STORE_S3_ENDPOINT=http://localhost:9000 \
SESSION_STORE_S3_BUCKET=test \
SESSION_STORE_S3_ACCESS_KEY=minioadmin \
SESSION_STORE_S3_SECRET_KEY=minioadmin \
    pytest tests/test_example_s3_session_store_live.py -v
```